**Error behavior of single-shot `query()` in the TypeScript Claude Agent SDK**

A single-shot `query()` throws after it yields an error result. File checkpointing code therefore wraps the `for await` loop in try/catch:

```typescript
try {
  for await (const message of response) {
    if (message.type === "user" && message.uuid && !checkpointId) {
      checkpointId = message.uuid;
    }
    if ("session_id" in message) {
      sessionId = message.session_id;
    }
  }
} catch (error) {
  console.error(`Session ended with an error: ${error}`);
}
```

If the failure was an error result, the loop has already captured the checkpoint ID and session ID used for rewinding files. Connection or process failures are different, because they yield no result message.